Years of old audiences and retired campaigns clutter the workspace that Leila, a growth analyst at a meal-kit company, has inherited. She plans a long cleanup with Claude and hopes to grant blanket permission once, so that removals run without interrupting her.

With the Customer.io connector in Claude's apps, that blanket permission isn't available for deletes. Every delete needs her approval, and the approval can't be set to always allow. Deletes go through their own tool, `cio_delete_api`, separate from the tools for reads and writes. According to the connector's listing, Claude also names the account and workspace it will change before any delete and waits for a yes. Leila should therefore plan to stay present during the cleanup and approve each removal as it comes.